**One authority fixed, another one broken**

Fatima's company has two private certificate authorities (CAs): one for the inspecting proxy and one for internal servers. She pointed `NODE_EXTRA_CA_CERTS` at a file holding only the proxy's root. Now Claude tab sessions in Claude Desktop on 3P (third-party inference) on her Macs reject an internal MCP server.

In Claude tab sessions, the agent (the Claude Code engine) uses that file in place of the CA list the app gives it. A private CA left out can stop working in those sessions. On macOS with Claude Desktop 4.16336.0 or later, the file should meet these requirements:

- It is one PEM file with the root certificate of every private CA that sessions need. Intermediate certificates can be included with their roots.
- Every user of the device can read it, and only administrators can change it.

Fatima adds the second root, then quits and reopens Claude Desktop.